**`forward_to` for an existing telemetry collector**

`forward_to`, under the Claude apps gateway's `telemetry` configuration, is where an organization adds a collector that already receives Claude Code telemetry directly. The step matters because sessions signed in through `/login` export to the gateway, which relays only to configured destinations. The alternative is to name the collector as the endpoint in a policy, which skips the gateway relay.